A finding gathered for a single-company earnings preview has to be stored together with the web address it came from. The URL is available because each Kensho Grounding `search` result carries one, pointing to the article, report or data page behind it, as S&P Global's skill states. The requirement is mandatory for Claude and appears under the label "CRITICAL — Capture Source URLs" in Phase 4 of `earnings-preview-single`, a skill of the S&P Global plugin in the anthropics/financial-services GitHub repository.